**Which part of the Outtake webinar matches which question**

The webinar "Long Running Agents: How Outtake built a cyber investigator on Claude" has three stated topics. The guide below pairs each one with the question it speaks to, after a note on the background they share.

*Why did Outtake build cyber agents at all?* AI is lowering the cost and raising the speed of operating online for bad actors. Outtake answered by building a fleet of cyber agents that find and take apart threat networks spanning fraudulent apps, cloned websites and fake executive profiles.

*How is Claude used in an investigation?* A viewer with this question should look to the topic on how Outtake uses Claude to autonomously investigate and map threat infrastructure at scale. The example is the Recon Agent, a cyber investigator built on Claude. The webinar's description on claude.com says that it "traces a single threat indicator to the full adversarial network behind it in minutes."

*How should an agent be built for work with many steps?* The relevant topic is practical patterns for building long-running agents that handle complex, multi-step workflows.

*What happens once such a system is deployed?* For that question, the webinar covers lessons learned from shipping agentic security workflows in production.